On deadline, a health reporter has a striking result that Claude found through the bioRxiv connector. The paper has a DOI, the identifier used in citations, and she is about to describe it as a vetted scientific study.

She should stop and check. Preprints on bioRxiv and medRxiv, the two servers that the connector reaches, are NOT peer-reviewed. They have passed only basic screening for plagiarism and non-scientific content. The DOI exists so that the preprint can be cited, and it is no sign of peer review. Manuscripts can also change, because version control tracks revisions over time. Before filing, she can ask Claude whether the preprint has since been published in a peer-reviewed journal, which the connector's `get_preprint` tool reports. If it has not, her story should call the work a preprint that has not undergone peer review.